`ZOOM_VIDEO_SDK_KEY` is a required environment variable in the macOS Video SDK reference of the partner-built Zoom plugin, a Claude plugin for planning, building and debugging Zoom integrations in the GitHub repository anthropics/knowledge-work-plugins. The reference gives its use as the "Video SDK app credential pair". A developer finds the value in Zoom Marketplace by following the path Zoom Marketplace -> Video SDK app -> App Credentials. It is one of three variables that the reference marks as required for a macOS app.